During a security review, Tomás finds files from yesterday's Claude coding session still inside a container that restarted overnight. His team runs a Claude Code self-hosted environment (public beta, Team and Enterprise plans) using the Docker Compose recipe for the runner, the process that executes cloud sessions inside their network.

The cause is this line:

```yaml
restart: always
```

It restarts the runner after any exit, covering crashes as well as the normal exit after draining, the runner's graceful shutdown. But a Docker restart policy restarts the same container with its writable layer intact, so the runner returns on a reused filesystem. Hardening guidance calls for a fresh container or VM that is destroyed when the runner process exits.

The Compose recipe is meant for evaluation. Before going to production, Tomás should either recreate the container for each run or use an orchestrator that does so.